**Unfilled placeholders and mislabeled metrics**

Text such as [RESULT_ACCURACY], [RESULT_COST] and [RESULT_RESPONSE_TIME] in a final answer means no real numbers were given. One Claude 3 Haiku answer contained exactly these strings. It correctly identified accuracy, cost and response time as the measured quantities, yet it replaced "95th percentile response time" with "average time" and "cost per request routing" with "total cost". Claude 3.5 Sonnet, judging it against the reference, returned false. The case appears in the recorded summary-indexing evaluation of the Claude Cookbook "Retrieval augmented generation" guide, published in July 2024.